Rafael's translation tool streams progress updates while it works, then sometimes discovers that it must ask the user about tone. His draft sends the question and keeps emitting updates on the same connection.

That ordering breaks the ephemeral (no server-side state) tool workflow of the Model Context Protocol (MCP) proposal SEP-2322, "Multi Round-Trip Requests" (created 2026-02-03, Final). The incomplete response, marked `"resultType": "input_required"`, terminates the original request. It is normally sent as a single response rather than on an SSE stream.

Sending it on an SSE stream, for example after progress notifications, is also legal for now, though a future SEP may change that. In that case it must be the last message on the stream, just like a normal response. Rafael can keep his progress notifications if all of them come before the question. The current MCP specification reflects any changes made after finalization.